Every Monday, someone at a craft brewery's office has to remember to open a chat with the agent that drafts the week's keg-rotation plan. When that person is on holiday, the plan never gets written. The brewery's developer considered building a small timer service but doesn't want another thing to maintain.

Self-hosted Claude Managed Agents covers this with a scheduled deployment, which runs an agent at set times so recurring work happens without anyone starting it. The brewery's own server starts a new session for each run, and no separate scheduler is needed. To request access to self-hosted Claude Managed Agents, the brewery contacts its Anthropic account team. One exception applies: if the server uses the company's own authorization service in place of the built-in roles, scheduled deployments aren't available.